Hana starts long tasks in Claude Code inside Ghostty, switches to her design tool, and returns to find Claude has been waiting for her. She wants a desktop pop-up at that moment.

A `Notification` hook, a script Claude Code runs on that event, can return an escape sequence in the `terminalSequence` JSON field. This Bash script suits terminals that read OSC `777`, such as Ghostty or Warp:

```bash
#!/bin/bash
input=$(cat)
title="Claude Code"
body=$(jq -r '.message // "Needs your attention"' <<<"$input")
seq=$(printf '\033]777;notify;%s;%s\007' "$title" "$body")
jq -nc --arg seq "$seq" '{terminalSequence: $seq}'
```

The `jq -nc --arg` call builds the JSON and escapes quotes, backslashes and newlines in the message. It works in interactive sessions with `async` and `asyncRewake` off. Multiplexers need setup first: in tmux 3.3 or later, add `set -g allow-passthrough on` to `~/.tmux.conf` and reload it; in GNU screen, keep Claude Code's window showing.